**Pairing session transcript: why does this ID have an `@` in it?**

*Two developers are reading the settings of a service that calls Claude Models on Google Cloud (Google managed).*

**Priya:** This line says `claude-opus-4-1@20250805`. Is the tail a typo?

**Tomás:** It's correct. That is the Agent Platform ID for Claude Opus 4.1. Five IDs here end in `@` plus a date. The others are `claude-opus-4-5@20251101` for Opus 4.5, `claude-opus-4@20250514` for Opus 4, `claude-sonnet-4@20250514` for Sonnet 4 and `claude-haiku-4-5@20251001` for Haiku 4.5.

**Priya:** Does a date mean the model is deprecated?

**Tomás:** Four of the five are, including ours. Claude Haiku 4.5 is dated but isn't marked deprecated.

**Priya:** Suppose we step up to Opus 4.8. Which suffix does it take?

**Tomás:** None. It's `claude-opus-4-8`. Opus 4.7 is `claude-opus-4-7`, Opus 4.6 is `claude-opus-4-6`, and Sonnet 4.6 is `claude-sonnet-4-6`.

**Priya:** How long do we have on Opus 4.1? I'll check the Claude API schedule.

**Tomás:** That calendar may not match ours. Google sets lifecycle dates for this offering, and they can differ from the Claude API's. The current retirement date is on Google Cloud's "Anthropic Claude models on Agent Platform" page. The same page shows which models a region offers, which matters because the lineup isn't the same everywhere. Searching "Claude" in Model Garden answers that too.

**Priya:** Must we edit the code by hand?

**Tomás:** Claude Code can migrate it to a newer model. We give it this:

```text
/claude-api migrate this project to the latest Claude Opus model
```